Mei tests a comment moderation prototype and sees one sample pass on Monday and fail on Tuesday with no code change. She suspects a bug in the rule logic.

In the pipeline from the Claude Cookbook guide "Content policy enforcement with Claude", the rule engine is deterministic, and extraction, where Claude fills typed fields from the content, is the only nondeterministic stage of the evaluation. A fuzzy boundary in the extraction schema can therefore shift verdicts between runs. The guide's own example is a new account posting "I wrote a longer response on my blog: [link]". The expected decision is `flag`, for new-account link review. On some runs the extractor judges the post `promotional: true`, which escalates the verdict to `block`. Neither extraction is wrong, because the schema left that boundary unclear. Mei should look at the field's description.